A bare request leaves Claude Fable 5 to work out on its own why the task exists. Naming the larger project, the audience and what the result enables lets the model connect the job to the information that bears on it, and results tend to improve, particularly for an agent running a long time across several workstreams. The fill-in form is "I'm working on [the larger task] for [who it's for]. They need [what the output enables]. With that in mind: [request]." This is the practice of stating intent alongside the request.